A craft brewery's ordering portal has a bot identity that its jobs use to call Claude. Now the developer wants a job that administers the whole organization and plans to point it at the same bot, which was created with the `developer` role.

That pairing is not allowed under Workload Identity Federation (WIF) on Claude Platform. A federation rule binds an issuer to a target service account, the non-human identity its tokens act as. A rule with `oauth_scope: org:admin` must target a service account whose `organization_role` is `admin`.

The developer therefore needs an `admin` service account first. That role is set with an interactive token from a personal login or in the Claude Console, never with a federated token. The `org:admin` rule itself is then created in the Console, because OAuth callers can only create rules scoped `workspace:developer` or `workspace:inference`.